# Code Review: A Python Summarizer for Compliance API Activities

This function turns records from the Claude Compliance API feed (`GET /v1/compliance/activities`) into one-line summaries. Each record is a parsed JSON dict.

```python
def summarize(a):
    t = a.get("type")
    if t == "claude_user_seat_tier_updated":
        return f"{a['user_email']}: {a['previous_seat_tier']} -> {a['current_seat_tier']}"
    if t == "cli_plugin_exec_policy_updated":
        return f"{a['cli_name']} op {a['op_name']} set to {a['max_permission']}"
    if t in ("claude_command_created", "claude_command_deleted"):
        return a["command_name"].upper()
```

**Seat branch.** Both tier fields are optional and nullable, so read them with `.get()`. Printing "None" also hides the meaning: a null `previous_seat_tier` indicates that the member had no seat before, and a null `current_seat_tier` indicates that the seat was removed. Include `user_id`, the member's tagged ID, because `user_email` is the address at the time of the change.

**Policy branch.** The activity fires when an admin sets or clears a plugin CLI's per-op permission ceiling, so "set to" is not always right. `max_permission` is 'allow', 'ask' or 'blocked', and null when cleared. `previous_max_permission` is null when no policy existed for the op. An `op_name` of `'*'` should read as the per-CLI default. Since `cli_name` comes from the plugin manifest, add `plugin_name`, `plugin_id` and `marketplace_id` to identify the plugin.

**Command branch.** `claude_command_replaced` is missing. `command_id` and `command_name` are both optional and nullable, so `.upper()` can fail.

```python
def summarize(a):
    t = a.get("type")
    if t == "claude_user_seat_tier_updated":
        old = a.get("previous_seat_tier") or "no seat"
        new = a.get("current_seat_tier") or "seat removed"
        return f"{a['user_id']} ({a['user_email']}): {old} -> {new}"
    if t == "cli_plugin_exec_policy_updated":
        op = "CLI default" if a["op_name"] == "*" else a["op_name"]
        old = a.get("previous_max_permission") or "no policy"
        new = a.get("max_permission") or "cleared"
        plugin = f"{a['plugin_name']} ({a['plugin_id']}, {a['marketplace_id']})"
        return f"{plugin} {a['cli_name']} {op}: {old} -> {new}"
    if t in ("claude_command_created", "claude_command_deleted",
             "claude_command_replaced"):
        return f"{t}: {a.get('command_name') or a.get('command_id') or 'unknown'}"
```